`anthropic.messages.create` is also the name of the OpenTelemetry span that the Claude API emits when it processes a request in a Message Batch. This span matches the API's regular span for a Messages request, with a few differences. It has no parent. It lacks `user.id` and `anthropic.request.service_tier`, and it lacks the request span attributes other than `error.type`.